**Choosing a vault credential type in Claude Managed Agents (beta)**

A vault in Claude Managed Agents holds the third-party credentials of one end user. There are four credential types in two categories, and the first question is how the target service is reached.

**The service is an MCP server.** Pick one of the three MCP types. Each is keyed by `mcp_server_url`. When the agent connects to a server at that URL during a session, the token is injected automatically.

- Choose `mcp_oauth` if the server uses OAuth 2.0. Adding a `refresh` block lets Anthropic renew the access token for you when it expires. Inside that block, `token_endpoint_auth.type` says how the refresh call authenticates: `none` for a public client, `client_secret_basic` for HTTP Basic authentication with the client secret, or `client_secret_post` for a client secret sent in the POST body.
- Choose `static_bearer` if the server accepts a fixed bearer token, such as an API key or a personal access token. Linear's server at `https://mcp.linear.app/mcp` with an API key in the `token` field is an example. There is no refresh flow to configure.
- Choose `wag` (workload authorization grants) if the agent should call an OAuth-protected server under its own identity rather than a user's. You store no token with this type.

**The service reads its secret from an environment variable.** Pick `environment_variable` for CLIs, SDKs and direct API calls. The key is `secret_name`, the name of the variable. The sandbox receives only an opaque placeholder, and the true secret is swapped in at egress, when a request goes out, so the agent never sees it. This type works for clients that send the secret value verbatim in the outbound request. Self-hosted sandboxes don't support it yet.